The Rollback phase closes the five-phase process of the example deployment-orchestrator agent in the sample `enterprise-devops` plugin, which Anthropic includes in the plugin-structure skill of its plugin-dev plugin. It runs only if needed. When it does run, the agent detects failure conditions, executes the rollback plan, restores the previous state and notifies stakeholders.